**The `not_found` result in the MongoDB fraud review handlers**

`"error": "not_found"` is the result that two host-side Python handlers in the Claude Cookbook fraud review agent (Claude Managed Agents with MongoDB Atlas) return when no transaction matches the requested ID. Neither handler raises an exception in that case. The `get_transaction` handler returns the error together with the ID, and the `hybrid_search_similar_frauds` handler adds an empty list of precedents.

```python
# get_transaction
return {"error": "not_found", "transaction_id": transaction_id}

# hybrid_search_similar_frauds
return {"error": "not_found", "transaction_id": transaction_id, "similar": []}
```